With a PNG in the working directory and no web address for it, a TypeScript developer can still have `claude-opus-5-6` say what it shows. The bytes are read from disk, turned into a base64 string and sent to the Claude API alongside the question in one user message. The part that carries the file is the image block's `base64` source.

```typescript
import Anthropic from "@anthropic-ai/sdk";
import fs from "fs";

const client = new Anthropic();
const imageData = fs.readFileSync("image.png").toString("base64");

const response = await client.messages.create({
  model: "claude-opus-5-6",
  max_tokens: 16000,
  messages: [{
    role: "user",
    content: [
      { type: "image", source: { type: "base64", media_type: "image/png", data: imageData } },
      { type: "text", text: "What's in this image?" },
    ],
  }],
});
```